Three-arm validation, known as the three-arm protocol, tests a preserved-thinking migration on the Claude API against a project's existing eval. Preserved thinking (on models such as Claude Fable 5.2, Opus 5.5+ and Claude Haiku 5.5) ties each `thinking` block to the conversation that produced it, so rewriting earlier turns invalidates later reasoning. The protocol frames the migration as an A/B/C experiment: Arm 1 is the current harness's score, Arm 2 measures that harness dropping reasoning, and Arm 3 measures the fixed harness. All three arms share one frozen set of inputs, and the protocol applies only when an eval exists.